**I spotted a `user_profile_id` field on Create Workspace and Update Workspace. What am I signing up for if I fill it in?**

Setting it attaches a user profile, the record for one of your end customers, to that Claude Platform workspace. From then on, every inference request through the workspace must carry that user profile's `uprof_` ID. The API rejects a request that sends a different ID, and it also rejects one that sends none, so your code still has to send the ID each time.

There is a deletion cost too. To delete the attached user profile, you first have to archive the workspace, and archiving can't be undone.